A real estate listing tool logs each time its agent gets guidance from a second model. The developer's counter watches for tool calls and outgoing messages, and it stays at zero. A second bug marks guidance as received when the helper thread ends, sometimes before the message has arrived.

Both symptoms follow from how the advisor works in Claude Managed Agents (beta). The advisor is a model that the primary thread consults mid-turn, in a thread named `anthropic.advisor`. A consultation emits no `agent.tool_use` event and no `agent.thread_message_sent` event, which explains the empty counter. He can count `session.thread_created` events whose `agent_name` is `anthropic.advisor` instead.

As for the second bug, delivery is not guaranteed to precede the advisor thread's `session.thread_status_idle` or `session.thread_status_terminated` event. He should mark advice as delivered only on `agent.thread_message_received` with `from_agent_name` set to `anthropic.advisor`.